**Admin role in a Claude Console organization**

The Admin role in a Claude Console organization is on the list of things a developer needs before building sign-up with Claude from a connector, which is in beta. Testing and review add a further condition about accounts: there has to be a Console Admin who manages the connector's listing on claude.ai, and who does so with the same Claude account.